Before answering setup questions, a solo practitioner asks what records the assistant will keep for her practice and whether a hasty answer will lock her in.

The litigation-legal plugin in Anthropic's claude-for-legal repository addresses both points in the orientation given by its `/cold-start-interview` skill. According to that orientation, the plugin maintains four things:

- a practice profile covering risk calibration, privilege conventions and house style
- a matter ledger, `_log.yaml`
- per-matter files: chronology, hold notices, histories and privilege logs
- a work-product archive

The plugin learns her role, her risk calibration or case theory, her dispute landscape or production setup, and her house conventions. It writes these into a plain-text file that it reads from every time. On her second worry the orientation is direct: "Everything you answer can be changed later."